A podcast hosting company has decided to use Claude Platform on AWS for generating show notes. Its C# developer reached for the Bedrock package because the name suggested AWS, and now wonders where to say which workspace the requests belong to.

In the Anthropic C# SDK, Claude Platform on AWS has its own NuGet package, `Anthropic.Aws`, separate from `Anthropic.Bedrock`, which serves Amazon Bedrock. The client class is `AnthropicAwsClient`, and it is available in beta.

The workspace ID can be supplied in either of two ways:

* Set `WorkspaceId` on the `AnthropicAwsClient`.
* Set the `ANTHROPIC_AWS_WORKSPACE_ID` environment variable.

For the show notes service, the developer installs `Anthropic.Aws`, creates an `AnthropicAwsClient`, and picks one method. The environment variable suits the company if it wants staging and production to use different workspace IDs without a code change.